An MCP client that wants tokens for a protected MCP server over HTTP cannot start the authorization flow until it holds a client ID. The 2026-07-28 Model Context Protocol specification makes this a MUST and calls the step client registration. The ID can come from pre-registration, from Client ID Metadata Documents, or from Dynamic Client Registration. That third route carries a warning: Dynamic Client Registration is deprecated and kept only so that clients can work with authorization servers that do not support Client ID Metadata Documents.